**Catching up on a cloud session from VS Code**

After you open a cloud session in VS Code and before you continue it locally, newer messages may arrive in that session. Claude Code 2.1.359 (January 5, 2027) added a link for fetching them, labelled "teleport again". To find a session by its branch, or to jump to claude.ai through the "Open on claude.ai" button, that version extended the VS Code Cloud list.